The Microsoft Visual C++ 2019 Redistributable is the alternative to bundling VC++ runtime DLLs with a Zoom Windows Meeting SDK app. A developer who takes this route requires users to install the package instead of shipping the DLLs. The Zoom plugin's deployment guide presents the option with a caveat, stating that "bundling the DLLs gives you more control and ensures compatibility."